**Letting the model pick which prompt handles a message**

A developer at a property management firm, Inés, sorts tenant messages with a pile of keyword `if` statements and then sends each to a different prompt. Messages phrased in unexpected ways land in the wrong branch.

The routing sample in the Claude Cookbook notebook "Basic workflows" (December 19, 2024) has a model do the sorting. Its Python function `route(input: str, routes: dict[str, str]) -> str` takes a dictionary that maps route names to specialized prompts and makes two LLM calls through the helper `llm_call`. The first is a classification call that chooses among `list(routes.keys())`, and the chosen name becomes `route_key`. The second handles the message:

```python
selected_prompt = routes[route_key]
return llm_call(f"{selected_prompt}\nInput: {input}")
```

Inés would supply entries such as `"repairs"` and `"rent"`, each with its own prompt, and expect two calls per message. The function is a sample, not production code.